A backend developer named Tunde wrote a script that tells Claude Code to approve certain shell commands automatically. One command still gets blocked, and another still stops to ask him. He suspects the script is broken.

The script is a PreToolUse hook, a shell command that runs before the permission prompt, and Claude Code is behaving as designed. Hook decisions don't bypass permission rules. Claude Code evaluates deny and ask rules whatever the hook returns. A matching deny rule blocks the call, including a deny rule set in managed settings. A matching ask rule still prompts, even when the hook returned `"allow"` or `"ask"`.

This deny-first precedence covers hooks defined in settings files and hooks in a plugin's `hooks/hooks.json`, so moving the hook from one to the other changes nothing. Tunde should look for the deny rule and the ask rule that match those two commands.